Nadia, a bookkeeper, asks Claude to collect last month's invoices from a supplier's website. The site is showing its login screen, because she hasn't opened it in a while, and she wonders whether Claude will get past that screen for her.

It won't. Claude in Chrome, which lets Claude read and act on pages in the Chrome browser, can't sign in to a tool for the user. When a site requires authentication, Nadia logs in once in her own browser. Claude then works inside the session she has already authenticated. The order is therefore: open the supplier site in Chrome, sign in, and then give Claude the invoice task. In that session Claude sees what she sees, so on a sensitive site she should narrow what Claude can act on and review actions before approving them.